**`batch.id` is worth storing after `batches.create`**

`batch.id` identifies the Message Batch that `batches.create(requests).await?` returns in the Anthropic Rust SDK. A batch in Claude's Message Batches API can take up to 24 hours, so the program should store this id. Later status checks and the fetch of results both take it as their argument.

```rust
let mut batch = batches.create(requests).await?;
println!("Created {}", batch.id); // store it

batch = batches.retrieve(&batch.id).await?;
```

Once the batch has ended, the same id goes to `batches.results(&batch.id).await?`.